**Paging criteria in the oncall-kit Interview**

Paging criteria are the first block of Phase 2 (Interview) in the `oncall-setup` skill of Anthropic's oncall-kit. For each metric worth paging on, the team defines a threshold, a sustain window and exemptions such as deploy windows or known-noisy periods. Claude suggests values from alert history, but under the kit's rule 15 the human sets the number.